**`server.json` for an npm package**

`server.json` describes a Model Context Protocol (MCP) server to the MCP Registry, which is in preview. For a server packaged on npm, the file holds `$schema`, `name`, `description`, `repository`, `version` and a `packages` array:

```json
{
  "$schema": "https://static.modelcontextprotocol.io/schemas/2025-12-11/server.schema.json",
  "name": "io.github.my-username/weather",
  "description": "An MCP server for weather information.",
  "repository": {
    "url": "https://github.com/my-username/mcp-weather-server",
    "source": "github"
  },
  "version": "1.0.1",
  "packages": [
    {
      "registryType": "npm",
      "identifier": "@my-username/mcp-weather-server",
      "version": "1.0.1",
      "transport": {
        "type": "stdio"
      }
    }
  ]
}
```

The package entry gives the registry type, the npm identifier, the version and the transport.